**Worked example: rearranging an onboarding flow in Claude Design without a mouse**

Priya has an onboarding mockup in Claude Design, where each screen is an artboard on the canvas and each piece of text, shape, or image is a layer inside it. She works on a Mac.

First she wants the second screen 22 pixels further right. She presses Tab until she reaches the title named artboard 2 of 4, then Space to select the artboard. Shift+Right twice moves it 20 pixels, at 10 per press, and Right twice adds two single pixels.

With that artboard selected, Cmd+D (Ctrl+D on Windows) gives her a copy. She changes her mind and presses Cmd+Z (Ctrl+Z) to undo. Delete or Backspace removes a selected artboard or layer, and Cmd+Shift+Z (Ctrl+Shift+Z) redoes. The editor sends her screen reader a short confirmation of each duplicate, delete, and undo.

From the artboard's title she presses Return (Enter on Windows) to reach its layers. Here the arrow keys change jobs. With or without Shift, they only take her to the next or previous layer and never move the layer itself.

To move a layer she holds Option (Alt on Windows). On a freely placed logo, Option+Down shifts it one pixel, and adding Shift makes it 10. On a button that belongs to a row, Option+Left swaps it with its neighbor, placing it earlier. Layers in rows, columns, and grids all behave this way: Up or Left moves them earlier, Down or Right later.

She presses Escape to leave the artboard, which stays selected, and Escape once more to clear the selection.